**List Telemetry Destination Workspaces (Claude API)**

List Telemetry Destination Workspaces is a Claude API endpoint that reads the workspace list of one telemetry destination. A destination is addressed by its ID, which has the form `tdst_...`, and the call is a GET request:

```
GET /v1/organizations/telemetry_destinations/{destination_id}/workspaces
```

The entries come back with the newest one first. Archived workspaces appear in the results, and a destination whose `workspaces.type` is `all` has no list, so it yields an empty page.